Incremental text can be requested in Claude Managed Agents whether a client is reading the session-level stream or one thread within the session. For the session, the client connects to `GET /v1/sessions/{id}/events/stream`. For a single thread, such as a subagent's, it connects to `GET /v1/sessions/{sid}/threads/{tid}/stream`. Either URL takes the same live-preview opt-in, the query parameter `event_deltas[]`.